**Do the Claude Code sample alerts cover lost capacity?**

*I loaded the sample runner and orchestrator rule groups, so I figure we're covered if runners disappear or sessions pile up. Anything missing?*

Yes. In Claude Code self-hosted environments (public beta, Team and Enterprise plans), alerts for lost runners, waiting sessions or a down orchestrator are extra Prometheus rules that you load beside the sample `claude-code-self-hosted-runner` and `claude-code-self-hosted-orchestrator` groups. Which ones depends on how you run runners, the processes that execute cloud sessions on your hosts:

- **Fixed fleet**: `ClaudeRunnersBelowFloor`
- **On-demand runners**, started by the orchestrator as sessions queue: `ClaudeOrchestratorSessionsWaiting`, `ClaudeOrchestratorQueueWaitHigh` and `ClaudeOrchestratorAbsent`

Don't load `ClaudeRunnersBelowFloor` for on-demand runners, because their count follows demand and it would fire whenever demand is low.